Claude in Chrome, the extension for paid plan users on the Chrome browser, continues a task after the user switches to a different tab. The condition is that Chrome stays open. A user can start a research task, move to email to handle something urgent, and Claude keeps gathering information in the meantime. If notifications are turned on, Claude sends an alert when it needs permission or when the task is complete.